**Why Claude Code skips a permission rule with stray text or a missing parenthesis**

When a permission rule in a Claude Code settings file has characters trailing its closing parenthesis, or lacks one of its two parentheses, Claude Code skips it. Only two forms are valid: a plain tool name (`Tool`) and a tool name with parenthesized content (`Tool(content)`), where the closing `)` is the final character. `Bash(ls *)` fits that pattern, while `Bash(ls) x` doesn't. The skipped entry is reported under the name "Malformed Tool(content) rule".